**Watching spend second by second**

After a runaway batch script, Amara, an on-call reliability engineer, wants an alarm that fires the moment Claude API consumption jumps. Her first idea is to poll Anthropic's organization usage figures every few seconds. The Usage & Cost Admin API is the wrong basis for that alarm, because it is designed for historical analysis, not real-time monitoring. Its two endpoints, `usage_report/messages` for token-level usage and `cost_report` for USD costs, take a period set by `starting_at` and `ending_at` and return data in time buckets. Usage can be bucketed with a `bucket_width` such as `"1h"` or `"1d"`. It fits the review after the incident: with an Admin API key, Amara can pull hourly usage for the past three days with `"group_by[]": ["model"]` and see when consumption rose and on which model.